`*anthropic.BetaManagedAgentsMemoryStore` is the Go type for a single memory store in the Anthropic Go SDK's beta API. Four methods of `client.Beta.MemoryStores` return it: `New`, `Get`, `Update` and `Archive`. `List` wraps the same element type in a page and returns `*pagination.PageCursor[anthropic.BetaManagedAgentsMemoryStore]`. `New` needs no ID argument, only a context and an `anthropic.BetaMemoryStoreNewParams` value.

```go
client.Beta.MemoryStores.New(ctx context.Context, params anthropic.BetaMemoryStoreNewParams) (*anthropic.BetaManagedAgentsMemoryStore, error)

client.Beta.MemoryStores.List(ctx context.Context, params anthropic.BetaMemoryStoreListParams) (*pagination.PageCursor[anthropic.BetaManagedAgentsMemoryStore], error)
```